The `evals/` directory inside a Claude Code plugin holds the eval suite that `claude plugin eval` runs. Every case in the suite is a subdirectory of its own, containing a prompt and one or more graders, which are pass/fail checks on what Claude produced. The prompt should be something a person using the plugin might type, for example a request that one of the plugin's skills is supposed to handle.